# How a Safety Case moves through the Case bucket

Enterprise Frontier Safeguards, a beta feature of Claude Platform, exchanges review work with your organization through files. A Safety Case is a request from Anthropic that your team investigate a set of messages, and the Case bucket is the storage you select under **Safety Case and Transcript storage**.

A case has three stages. Anthropic first writes the Safety Case to the bucket as JSON, along with a Transcript (a readable copy of a prompt and Claude's response) for every message it holds a copy of. Your team then investigates and puts a response file in that same bucket. Finally, Anthropic closes the case. Anthropic may also write Safety Notices, which are messages about your cases.

Each kind of file has its own prefix, shown here as Amazon S3 paths:

| Prefix | Contents | Access |
| --- | --- | --- |
| `review-cases/` | One file per Safety Case | Read by triage and reviewers |
| `review-notices/` | One file per Safety Notice that is written as a file | Read by triage and reviewers |
| `transcripts/flagged/` | A Transcript of each message in a case | Read by reviewers |
| `review-responses/` | Your response to each case | Written by reviewers |

One identifier ties the pieces together. A case's `id` begins with `rvc_`, and the case lives at `review-cases/<id>.json`. That `id` also names your response file, and the Safety Cases API refers to the case by it.

The response window is 7 calendar days, counted from the file's `created_at` timestamp in UTC. `status.type` is either `open` or `closed`, and only a closed file carries `status.reason`. The reason is `null` when Anthropic gave none. Otherwise its `type` is `responded` when Anthropic has your response, `window_ended` when the 7 days passed without a valid one, or `ended_by_anthropic` when Anthropic ended the case early. More values can be added.